An engineer who maintains a lab's GPU machine wonders whether one structure predictor could replace the three that a design screen runs. The PD-L1 back-test for Binder Gauntlet (`binder-gauntlet/backtests.md` in Anthropic's life-sciences repository) bears on that. The screen averages interface confidence (ipSAE) from ESMFold2 fast, ESMFold2 full with alignment, and Protenix with alignment. On its own, Protenix was the noisiest program on presumed non-binders: its best seeds reached 0.44 for Top7, 0.42 for brolucizumab and 0.33 for the anti-EGFR adnectin. The page therefore credits the clean separation of negatives to the three-program mean and to no single program. The same test checked whether antibody-shaped proteins fool the screen. The two antibody-format negatives, a caplacizumab single domain and the single-chain Fv brolucizumab, scored 0.01 and 0.15, like the other negatives, so antibody format alone did not produce false positives.